**Q: I work near a robotics group. Who is Custom Universe meant for, and can it place objects at exact distances?**

Custom Universe, the third-place project at the Claude Opus 4.8 Build Day hackathon, targets robotics labs, which need large volumes of synthetic data to train robots for particular tasks and settings. A lab can scan a machine from a factory floor, put it into a scene, and generate data to fine-tune a robotics model for that exact environment. Setups like this usually mean hiring physicists and engineers to handle physics and collision geometry, while Custom Universe lets you arrange a scene by dragging objects. Exact distances were still to come as of June 2026: the team planned to add precise placement, such as nudging an object 30 centimeters across a kitchen counter.